# Briefing for plugin authors: how repository shape affects scan-plugins

Marketplaces that run the scan-plugins GitHub Action from anthropics/claude-plugins-community send external plugins to Claude for a policy review and run a static check on their MCP servers. How a plugin is built determines how it is handled.

**Size.** Beyond 1.5 MB of text, a plugin no longer fits one request and is split into parts of at most 1 MB, up to 40 of them. Each file lands in at least one part. The list of files, along with the manifests, hooks and MCP configuration at their usual paths, is repeated in all of them. Passing requires every part to pass. The split has a known limit: each part is judged by itself, so an issue that shows only in two files of different parts can be missed.

**Shapes that prevent review.** A plugin is not reviewed if it needs more than 40 parts, has over 5,000 files, or has one file with too much text for a part. The same applies to a submodule, a Git LFS file or other git filter, names that differ only in case, and a symlink that doesn't lead straight to one of the plugin's own files. Any file that isn't text also prevents review, apart from images, fonts, documents and zip archives of at most 4 KB.

**MCP launch commands.** The pin check flags a server whose `command` is `npx`, `bunx`, `uvx` or `pipx` with a floating spec, meaning a dist-tag like `@latest`, a version range, or a bare unversioned name that isn't locally vendored. A bare name under a symlinked `node_modules` is floating too. Pinning the entry's source SHA does not fix such code, which the registry resolves at session start.